**Top-left corner of the model × effort grid**

The top-left corner is where the staircase walk for reducing Claude cost begins. With tiers as rows ordered by capability and effort rising left to right, that cell is the highest cost-plausible new-generation tier at low effort. No other corner makes the walk unambiguous. From here, passing the quality floor prunes in one direction and failing prunes in the other. From the bottom-left corner, a fail leaves two uphill options, a higher tier or more effort, and choosing requires probing both.